Claude Platform on AWS and Claude Models on Google Cloud (Anthropic managed) share a core of models for compaction, the beta that summarizes older conversation context. Through both the Messages API and Managed Agents, each supports Claude Fable 5.2, 5.1 and 5; Claude Opus 5.6, 5.5, 5, 4.8, 4.7 and 4.6; Claude Sonnet 5.6, 5.5, 5 and 4.6; and Claude Haiku 5.5. Each also lists Claude Haiku 4.5, for Managed Agents only.